**`"updates"` and `"summarized"` display values**

`"updates"` and `"summarized"` are the two `thinking.display` values that let an interface show what Claude Fable 5.2 writes between tool calls. With `"updates"`, which is in beta, the progress updates arrive as text while reasoning stays hidden. With `"summarized"`, you receive both. In either case, render the non-empty `thinking` blocks between `tool_use` blocks. Claude Fable 5.2 returns this narration in `thinking` blocks, at most one before each tool call, where Claude Opus 5 returned `text` blocks.